Every morning Priya, a QA tester, has to log in again to the staging app she views inside the Code tab of Claude Desktop. On other days she wants the opposite: a clean slate to test what a first-time visitor sees.

Both controls sit in the **⋯** menu of the Browser pane, Desktop's built-in browser. **Keep cookies** decides whether the Browser holds on to cookies once she quits Desktop, so it is the option to look at for the repeated logins. **Clear browsing data** wipes the data the Browser has saved, which suits her first-visit tests.

The cookie choice has an exception. In an SSH session, where Claude works on a remote machine, the cookies are lost no matter which **Keep cookies** option Priya picks.